The `models` list on a `model_group` entry in the Claude Rate Limits API shows which model IDs and aliases share that entry's limits. It can include models that `group.display_name` never mentions. Anthropic's example response from `/v1/organizations/rate_limits` has a group labeled "Claude Opus 5.5" whose list has two members, so Claude Opus 5.5 and Claude Opus 5.6 draw on one set of limits there:

```json
{
  "group": {
    "type": "model_group",
    "id": "rlg_01Hq7YkP3mZ9dTwRx4cVbN2s",
    "display_name": "Claude Opus 5.5"
  },
  "models": ["claude-opus-5-5", "claude-opus-5-6"]
}
```

The label is for display only and might change.